**Which Claude Tag API endpoint updates the org-wide Slack defaults? I can only find channel and workspace updates.**

You haven't missed one. Your organization's Slack defaults, the broadest level of Claude Tag settings, can't be changed through the Claude Tag API (beta, Claude Enterprise only). An organization owner changes them in claude.ai, mostly on the **Slack** page of the Claude Tag settings at https://claude.ai/admin-settings/claude-tag/channels/slack.

Through the API you work on the two nearer levels, with Update Slack Channel and Update Slack Workspace. If your rollout depends on an organization-wide default, ask an owner to set it in claude.ai.